Tailoring the AI Fluency Framework to a particular field is collaborative work in Claude Academy's course on teaching AI Fluency. Educators draw on what they know about their subject and join with colleagues to produce applications of the 4Ds that fit their own discipline. In the order of the course, this work belongs to the lesson that comes directly after "AI's impact and your discipline".